A request of 20,000 uncached input tokens to Claude Opus 5.5 costs $0.08 USD for input at $4 per million, and a billed decline before any output costs exactly that, with nothing added for declining. Sending the request on to Claude Opus 4.8 is priced at that model's normal rates, again with nothing added for switching. Each attempt uses the ordinary prices of the model that handled it, because Claude Platform sets no dedicated fee for refusals and fallback.